Free-form reasoning and schema-bound output can come from the same Claude API request on Claude 5.5 and earlier models. A request to Claude Opus 4.7 might define a structured outputs schema with only three fields and also use thinking, and the thinking is not limited to those fields or to JSON. The reason lies in how the compiled grammar is handled: grammar state resets between sections, so the schema has no hold on the thinking.